**My call to create a Zoom meeting keeps throwing errors and I can't tell whether I sent bad data or pointed at the wrong person. How do I tell them apart?**

Look at the text of the error message. The Zoom plugin's meeting lifecycle example, in Anthropic's knowledge-work-plugins repository, sorts failures that way around its `createMeeting` helper, which posts the meeting to the Zoom REST API and includes Zoom's message in the error it throws:

```javascript
try {
  await createMeeting(accessToken, meetingData);
} catch (error) {
  if (error.message.includes('Invalid field')) {
    console.error('Validation error:', error);
    // Check start_time format, type value, etc.
  } else if (error.message.includes('User does not exist')) {
    console.error('Invalid userId');
  } else {
    throw error;
  }
}
```

`Invalid field` is treated as a validation error, which calls for checking things such as the `start_time` format and the `type` value. `User does not exist` means that the `userId` is invalid. Anything else is rethrown.